Enterprise Admin Console changes for Claude for Microsoft 365 don't arrive instantly. After an admin saves a setting, it usually reaches an add-in in Excel, PowerPoint, Word, or Outlook within about 10 minutes, provided that the add-in is online. When a member still doesn't see the change after that, the admin should ask them to restart the Office app that hosts the add-in.